Hours into debugging, a graduate student still cannot tell why her copy of the long-horizon coding agent demo keeps failing. She looks for container logs in CloudWatch and finds that no log group exists.

The deployment notes (`LEARNINGS.md`) of the archived `anthropics/riv2025-long-horizon-coding-agent-demo` repository explain one cause. The CDK-generated `AgentCoreCloudWatchPolicy` allowed only `cloudwatch:PutMetricData` and included no `logs:*` permissions. The OTEL exporter, which is configured to write the agent's logs to CloudWatch Logs, silently failed to create the log group or write events.

As a consequence, any container error was completely invisible, and the notes say this made every subsequent debugging step much harder. The documented fix is an inline policy on the AgentCore execution role that grants the missing `logs:` actions.